# Questions about server timing for Claude Code MCP tool hooks

An MCP tool hook (`"type": "mcp_tool"`) depends on its MCP server being reachable when a Claude Code event fires. The answers below cover what happens when it isn't ready.

**Does Claude Code wait for a server that is still connecting?**
That depends on the event. If a hook on the event could block or change the result, as with `Stop` or `PreToolUse`, Claude Code holds off calling the tool until the server connects. If the event is only observational, as with `SessionEnd` or `Notification`, it doesn't wait.

**How long can that wait be?**
Two limits apply. The wait never exceeds `MCP_TIMEOUT`, and it stays within the `timeout` of the hook itself.

**What about a server whose status is `cached`?**
It connects when the hook calls its tool. Should the server not be connected at that point, the hook fails.

**Will the hook prompt me to sign in to a server that uses OAuth?**
No. An MCP tool hook does not start an OAuth flow. Run `/mcp` and authenticate the server before relying on the hook.

**Is an MCP tool hook on `SessionStart` ever useful?**
Yes, later in the session. Claude Code skips it at launch, including launches with `--continue` or `--resume`, but `SessionStart` fires again after `/clear` or a compaction, and `mcp_tool` hooks run on those occasions.

**How do I do setup work the session needs from its first moment?**
Attach a `type: "command"` hook to `SessionStart` in place of the MCP tool hook.